The row under the prompt box in the Claude Desktop Code tab is where a new session is set up before the first message goes out. There you choose the environment, meaning where Claude runs, along with the project folder and the model. You also pick a permission mode. Then you type the task and press Enter to start. The permission mode and the model are not locked in, and either can be changed while the session is underway.